**Our legal team writes to outside firms in a single casual line. I assume /oc-status can match that instead of forcing a numbered list on us?**

That assumption holds. The `/oc-status` skill in the litigation-legal plugin of Anthropic's claude-for-legal repository has a numbered email skeleton covering status, deadlines, decisions and budget, but it does not enforce a minimum template. It tells Claude to match the house style recorded in the plugin's configuration file:

```
~/.claude/plugins/config/claude-for-legal/litigation-legal/CLAUDE.md
```

If that file sets the tone as "one line, first name, done," the draft follows it and skips the bulleted structure.